**Q: I've always written "If in doubt, use [tool]" so Claude doesn't skip my tools. On Claude Opus 4.6 it calls them constantly. Fix?**

Delete that line. Tools that undertriggered on previous models are likely to trigger appropriately on Claude Opus 4.6, so "If in doubt, use [tool]" now causes overtriggering, meaning calls you didn't need. Blanket defaults deserve a rewrite too. Replace this:

```text
Default to using [tool]
```

with targeted guidance:

```text
Use [tool] when it would enhance your understanding of the problem.
```

Should Claude Opus 4.6 remain overly aggressive after those prompt edits, the fallback is a lower setting for the Claude API's `effort` parameter.